**We shelved a feature in summer 2025 because we wanted citations on documents coming back from our own tools. Did the Claude Platform ever add that?**

Yes, shortly after. On September 3, 2025, Anthropic launched support for citable documents in client-side tool results. A client-side tool is one that runs on your side, with your code sending the output back to Claude as a tool result. With that launch, such a tool result could carry a document that Claude was able to cite. If your tool pulls up, say, a style guide or a product spec, the feature you shelved is worth revisiting. The "Handle tool calls" page in the Claude documentation covers the details.